# Worked Example: Managing an Auto Receptionist in the Zoom Phone API

This walk-through follows one auto receptionist through the operations listed in the Phone reference of the Zoom plugin for Claude. Paths are relative to `https://api.zoom.us/v2`, and `{autoReceptionistId}` is the placeholder for the receptionist's ID.

A developer first lists the existing auto receptionists, adds one, and reads it back:

```
GET  /phone/auto_receptionists
POST /phone/auto_receptionists
GET  /phone/auto_receptionists/{autoReceptionistId}
```

Phone numbers are assigned next:

```
POST /phone/auto_receptionists/{autoReceptionistId}/phone_numbers
```

The receptionist's policy is read with GET and updated with PATCH. A policy subsetting, addressed by `{policyType}`, is added with POST, and the same path accepts PATCH to update it and DELETE to remove it:

```
GET   /phone/auto_receptionists/{autoReceptionistId}/policies
PATCH /phone/auto_receptionists/{autoReceptionistId}/policies
POST  /phone/auto_receptionists/{autoReceptionistId}/policies/{policyType}
```

Later changes to the receptionist itself use PATCH on `/phone/auto_receptionists/{autoReceptionistId}`. To take one number away, the developer names it; to clear every number, the developer deletes on the collection path:

```
DELETE /phone/auto_receptionists/{autoReceptionistId}/phone_numbers/{phoneNumberId}
DELETE /phone/auto_receptionists/{autoReceptionistId}/phone_numbers
```

Finally, DELETE on `/phone/auto_receptionists/{autoReceptionistId}` removes it. That operation, `deleteAutoReceptionist`, is described as deleting a non-primary auto receptionist.

Each call above is a distinct operation, and Zoom Phone scope names are set per operation and often granular. The plugin's reference therefore says to check each operation's API Hub page for the exact scopes before implementation.